**Our ticketing system has an MCP server that isn't exposed to the internet. Can Claude call it at all, and from which products?**

An MCP tunnel on Claude Platform, currently in research preview, is built for this: it links a workspace to Model Context Protocol servers inside your private network. Claude Managed Agents and the Messages API can both reach the ticketing server through it. Neither can do so until the tunnel is active, which takes two things at once: an active CA certificate, and a connected tunnel stack (the cloudflared connector and Anthropic's proxy running in your network). The claude.ai app is excluded, because tunnels created through the Claude Console are not offered there as connectors.